# Reading a first plugin inventory from the Plugins API in Python

The Plugins API lets a Claude Enterprise organization inventory and manage its plugins, which are packages of skills, commands, agents, hooks, MCP servers and CLIs that extend Claude for members. It is not available to Claude Platform (Claude Console) organizations or to organizations with HIPAA readiness enabled. With an Enterprise Admin API key in the `ANTHROPIC_API_KEY` environment variable, this Python SDK code lists the plugins in the organization's own marketplaces, newest first:

```python
client = anthropic.Anthropic()

plugins = client.organization.plugins.list(owner_type="organization", limit=20)

# Automatically fetches more pages as needed.
for plugin in plugins:
    print(f"{plugin.id}: {plugin.name}")
```

The loop keeps requesting pages until it runs out, so `limit=20` sets the page size and does not cap the total.

Each raw response holds a `data` array of plugin objects and a `next_page` cursor, such as `page_xK9f2LqT7vNw3pRzBd8sHy`. The fields of a plugin object fall into a few groups:

- Identity: `type` (`"plugin"`), `id` (a `plugin_...` value), `name`, `display_name` and `description`.
- Versions: `served_version_id`, `served_version_pinned`, `latest_version_id` and `manifest_version`.
- Origin: `owner`, `marketplace_id` and `created_by`.
- Installation: `organization_installation_preference` and `organization_installation_preference_inherited`.
- Contents: `content_scan`, `components` and `reach`.
- Timestamps: `created_at` and `updated_at`.

Two of the version fields are easy to confuse. The version that members receive is `served_version_id`, while `latest_version_id` names the newest one stored. When `served_version_pinned` is `true` and the two IDs differ, the plugin is held at an earlier version and the newer upload exists without being served.

A key with the `read:plugins` scope is enough for this listing. That scope covers all `GET` endpoints of the Plugins API, archive downloads among them, and it also permits marketplace validation.